Embedding an outside website in an `<iframe>` within an MCP App in Claude depends on two things. One is on Claude's side: Claude has to allow the site's origin for the developer's connector. The other is on the app's side: since external origins are blocked by default, the app declares the origin, for example `https://editor.example.com`, in its `_meta.ui.csp` object. The array that holds such embedded origins is named `frameDomains`.